A solutions engineer at a travel company wants to compare Claude models on airline tasks using Sierra's benchmark. She has found the general instructions for comparing models and settings, but they say nothing about this benchmark's flags or files.

The details she needs are in `references/tau2-bench.md`, part of the eval-audit-and-sweep skill from the Picking the Right Model workshop at the Code with Claude conference (GitHub repository anthropics/cwc-workshops). A sweep runs one eval across models and inference parameters, such as extended thinking and effort. The general method is in `references/sweep.md`. The tau2-bench file is read alongside it whenever the eval under test is Sierra's `tau2-bench`. It makes the generic guidance concrete for that harness and for the workshop demo, and it changes nothing in the general method, so she needs both files.